The `k12-lesson-plan-creation` skill for Claude for Teachers requires at least one visual scaffold in every math lesson. The scaffold is a `data_table`, `number_line` or `fill_table` organizer registered in `shared`, and it is pulled into the lesson plan with a teacher-facing rationale beside it. Whether it also appears on the student page depends on what it is. A blank `fill_table` that students complete, or a `number_line` that they mark, belongs on the worksheet. A worked reference table showing the operation or answer structure is teacher-only, because printing it gives away the thinking.